The Chatbase plugin in the Claude marketplace is the official Chatbase customer support MCP server and Claude connector. MCP (Model Context Protocol) is the means by which Claude reaches an outside service's tools, and here the service is Chatbase, an AI customer support platform with chatbots and a help desk. Once connected, Claude can act inside a Chatbase workspace: it works help desk tickets, fixes wrong answers given by the chatbot, updates the chatbot's knowledge, and reviews conversations, leads and calls.